Support for server-side fallback, the beta that reruns a classifier-refused request on another model through the `fallbacks` field, covers ten models. In the Fable line they are `claude-fable-5-2`, `claude-fable-5-1` and `claude-fable-5`. Mythos has `claude-mythos-5-2` and `claude-mythos-5-1`. Opus has `claude-opus-5-6`, `claude-opus-5-5` and `claude-opus-5`, and Sonnet has `claude-sonnet-5-6` and `claude-sonnet-5-5`. The beta header is `server-side-fallback-2026-07-01`, and the platforms are the Claude API and Claude Models on Google Cloud (Anthropic managed).